`known_marketplaces.json`, stored under `~/.claude/plugins/`, is Claude Code's record of the plugin marketplaces it has fetched. If settings declare a marketplace that this file doesn't contain, Claude Code handles the gap in the background after the session starts. It clones the marketplace, and it can download enabled plugins that aren't in the cache yet. When the session is interactive, Claude Code follows up by reloading plugins.